**Does the Windsor.ai Plugin Cover Your Data? A Decision Guide**

Four questions help match the Windsor.ai Ads and Marketing Data plugin, from the Claude marketplace, to a team's platforms and reporting needs.

**1. Is the platform one of the main ad, social or analytics sources?**
In Claude, Cowork and Claude Code, the plugin analyzes data from Google Ads, Meta Ads (Facebook Ads), Google Analytics 4, Search Console, Google Business Profile, Instagram, Facebook Pages, YouTube and TikTok.

**2. If not, is it among the additional sources?**
According to the listing, coverage extends to Microsoft Ads, LinkedIn, Threads, Amazon, Shopify, Google Merchant Center, Stripe, HubSpot, Salesforce and GoHighLevel. A platform missing from both lists may still be included, because the listing also claims the rest of Windsor.ai's 350+ sources without naming each one.

**3. Which reports are needed?**
The plugin reports on campaigns, keywords and search terms. It also reports on quality score, impression share and ROAS, which stands for return on ad spend.

**4. Will the work happen in a terminal?**
For Claude Code, the listing gives a separate description with a different count. It says the plugin connects Claude Code to 325+ business data sources via Windsor.ai and lets users query them directly from the terminal. Six kinds of data are named: marketing, sales, CRM (customer relationship management), ecommerce, finance and analytics. Google Ads, Meta, HubSpot, Salesforce, Shopify and Stripe are its examples, along with hundreds more. A Claude Code user with a Shopify store and Google Ads campaigns could therefore query data from both in the terminal.